`web_search_requests` is an example of the server tool usage counts in a Messages API response, and counts of this kind aren't on the request's OpenTelemetry spans. The Claude API instead emits a tool span for each use of a server tool. A tool span's name is a fixed name, a space, and the tool name, and for a server tool that the API runs in the request, it is a child of the API's `anthropic.messages.create` span.